Implicit membership is what every Workload Identity Federation service account (`svac_...`) has in its organization's default workspace on Claude Platform, with no request needed to set it up. It covers that workspace alone. Federated tokens act as the service account, and they can act in a workspace only when the account is a member there. Any other workspace therefore requires an explicit membership first, managed in the Admin API at `/v1/organizations/service_accounts/{service_account_id}/workspaces`.